**Accepting any 1.x release, or exactly one**

How tightly a project constrains the Claude API's Python SDK determines the specifier it writes when leaving 0.x. A team that pins everything exactly uses `anthropic==<latest 1.x>`, filling in the newest 1.x release. One that prefers compatible-release syntax writes `anthropic~=1.0`, or `^1.0` under Poetry. To state explicit bounds that admit 1.x and stop before 2, the form is the range below. Extras such as `[bedrock]`, `[vertex]` and `[aiohttp]` need no edit in any style.

```
anthropic>=1,<2
```